**I expected a tool named "computer" but got `screenshot`. Is that a bug?**

*My handler assumes the block's `name` will say "computer" or "browser". It doesn't.*

That assumption is the problem. In the Claude API, computer use and browser use are toolsets, meaning groups of member tools. A `tool_use` block (Claude's request to run a tool) for one of these members puts the member tool in `name`, such as `screenshot` or `navigate`. The toolset is identified by an additional field, `toolset_name`, whose value is `"computer"` or `"browser"`. Change your handler so that it dispatches these blocks on the pair of fields: `toolset_name` says which toolset the call belongs to, and `name` says which member Claude is calling.